**We run sandboxes three different ways across teams. Which ones get session files copied in and out?**

With self-hosted Claude Managed Agents, it comes down to how each team's sandboxes run. Copying here means the server placing attached files in the sandbox and making the agent's output files downloadable, which is part of the Files API preview.

- **Docker Compose:** copying begins as soon as the Files API is turned on, with no second switch.
- **Kubernetes:** the Files API alone isn't enough. Copying has to be turned on as its own step.
- **Workers you start yourself:** these need another way to move data in and out.

So the Compose team is done after configuring the file store, the Kubernetes team has one more task, and the third team needs its own data transfer.